A sales director learns that one customer received two different prices for the same housing, from two people in her own office. Several versions of the price are in circulation, and nobody can say what was given up along the way.

The `quote-build` skill in Anthropic's Claude for Manufacturing plugin describes this outcome and names its cause: treating a customer's counter, meaning a request to change a quote already sent, as a fresh quote. According to the skill, that habit is how a plant ends up with four versions in circulation, no record of what was conceded, and two people quoting the same job to the same customer at different prices. It says this happens constantly and is "entirely a bookkeeping failure."

The skill's remedy is to have Claude revise the existing quote in place and preserve a change record of each revision.